**Q: I assumed Claude Tag has one identity for our whole organization. Is that wrong?**

Yes, that's wrong. In Claude Tag, a new channel gets its own agent, and each agent has its own subject in the identity token that federated agent access presents to your gateway, AWS, Google Cloud, or authorization server. Each group DM also gets its own agent, and so does each direct message from a member without a Claude account. There are exceptions for channels, such as a public channel shared across workspaces in your Enterprise Grid. The practical effect is that a rule listing exact subjects refuses each new agent until its subject is added, so a connection that works in one channel can fail in a new channel or group DM.